An education technology company uses the Claude Platform for its engineering work and Claude Enterprise for its staff. A developer's nightly job reads Claude Code metrics with a key beginning `sk-ant-admin01-`. She points the same key at the company-wide adoption endpoints, and it does not get her the data.

That key is a Console Admin API key, which cannot call the Claude Enterprise Analytics API. The mix-up is understandable, since the Claude Code Analytics API and the Claude Enterprise Analytics API both appear under the Admin API reference. They are still separate APIs with different key types.

An organization that uses both products can provision both keys. She keeps the Console Admin API key for the Claude Code Analytics API and asks the primary owner to create an Analytics API key in claude.ai with the `read:analytics` scope. Each API then supplies its own data.